**Our wrapper library always fills in `top_p` and `top_k` with their defaults. That's harmless when we move from Claude Opus 4.5 to Claude Opus 5.6, right?**

It isn't harmless. On Claude Opus 5.6, a Messages API request that includes any of the sampling parameters `temperature`, `top_p` or `top_k` can be rejected with a 400 error, and passing the default value doesn't protect you. This is a breaking change for code that comes from Claude Opus 4.6, Claude Opus 4.5 or Claude Opus 4.1.

Change the wrapper so that it leaves all three fields out of the request entirely. If you tuned those values to shape the output, describe the behavior that you want in the prompt, since prompting is the way to guide Claude Opus 5.6.